**I assumed live transcription in Zoom's Video SDK gives you a plain stream of text, with no idea who said what and no translation. Is that accurate?**

No, it does more than that. The Windows Video SDK example in the partner-built Zoom plugin, part of Anthropic's knowledge-work-plugins repository, describes live transcription as providing real-time captions of speech and lists four features. Automatic speech recognition turns the speech into text. Multiple languages are supported. Speaker identification is included, so a caption can be attributed to the person who spoke it. Translation is available too, and the example marks it as optional, so an app can show captions without it.